**Our scanner flagged a web page that a tool fetched earlier: it contained commands aimed at Claude. What should the sanitized message look like?**

Keep the `tool_result` block, because its `tool_use` needs one, and swap the content for a short note:

```json
{ "type": "tool_result", "tool_use_id": "toolu_01", "content": "Removed." }
```

Next, delete every `thinking` and `redacted_thinking` block after that result, since each can repeat the injected text and you can't look inside. On Claude models with preserved thinking, such as Claude Opus 5.6, this cleanup takes priority over keeping the thinking valid.

Sanitizing the history doesn't reverse anything that already happened. Later turns might have acted on the injected commands, so review the tool calls made since that result and undo what you need to.